Claude for Outlook can do a set amount of mailbox reading with no approval prompt. In each step, meaning each piece of code that Claude runs, it can list up to 25 emails from the user's folders, for example the newest in a folder or those from one sender. It can also open emails it has already found. Since the allowance applies step by step, the total read across several steps can exceed 25 without a prompt. Emails selected in Outlook and the open conversation are readable without asking too, and they are not counted toward the 25.